**Q: Why would the Claude for Manufacturing setup hand IT a report spec instead of pushing for system access? It seems like the slower route.**

Anthropic's onboarding interview guide for the Claude for Manufacturing plugin argues the opposite. Its reasoning is that IT is "far more willing to schedule a report than to issue credentials." For that reason, it calls the export request specification, a written description of the file IT should schedule, "frequently the fastest path to data in the whole build." The specification has a second use as well. A file dragged into the conversation is accepted on a first run but is recorded as manual, not scheduled. The same spec is the path for turning that manual file into one that lands on a schedule.